**Q: My `--transform` tidies successful `ant` responses nicely. What's the equivalent when the Claude API returns an error, and can I see the wire traffic too?**

Error responses have their own pair of flags in the `ant` CLI. `--format-error` works like `--format`, choosing the output format, and `--transform-error` works like `--transform`, reshaping the content with a GJSON path. Both apply to error responses.

For the traffic itself, add `--debug`, which prints the full HTTP request and response to stderr:

```bash
ant models retrieve --model-id claude-opus-5-6 \
  --format-error yaml --debug 2> trace.txt
```

The `2>` redirect captures stderr, so the request and response land in `trace.txt`. All three are global flags.